Twice in one month, someone on Aisha's team deployed to the wrong part of the world because of a leftover terminal setting. As tech lead, she wants a lasting fix in their forked coding agent.

The fork comes from Anthropic's archived riv2025-long-horizon-coding-agent-demo repository. An exported shell `AWS_REGION` counts as defined, so it overrides the Makefile's `?=` default. LEARNINGS.md recommends three changes:

1. Remove `export AWS_REGION` from the Makefile's top level, where it re-exports the possibly wrong value into every subprocess.
2. Keep the target region in a separate, non-exported internal variable such as `CF_REGION`, and pass it explicitly only where needed.
3. Document in the README that deployers must `unset AWS_REGION` or override it on every `make` invocation.

An explicit override looks like this:

```bash
make deploy-infra AWS_REGION=<REGION>
```